Can Claude Haiku 5.5 be told not to think at all? It can, provided the request runs at `high` effort or below. Before doing so, a developer whose real goal is faster or cheaper responses should adjust `effort` instead, since that parameter is the better way to balance quality against speed and cost. When thinking does need to be off, the request includes this setting:

```json
"thinking": {"type": "disabled"}
```